When a Claude Enterprise organization fetches its default Claude Code managed settings from the beta endpoint `GET /v1/organizations/claude_code/managed_settings/rbac_group_default`, the version header can be left off but the beta header cannot. The optional one, typed as a string, is `anthropic-version`. The mandatory one, typed as an array of AnthropicBeta values and set to `ce-claude-code-managed-settings-2026-10-06`, is `anthropic-beta`; omitting it yields `404`.